Set `ANTHROPIC_WEBHOOK_SIGNING_KEY` in the environment of a Rust process that verifies Claude Managed Agents (beta) webhooks. This variable holds the secret used for verification, and a client constructed with `Client::from_env()` reads it from there. Since the client already has the secret, `verify` is called with only the raw body and the headers:

```rust
// `client` was built with Client::from_env()
let event = client.beta().webhooks().verify(&body, &headers)?;
```